Step-by-step control over a Claude API tool loop in Ruby comes from four calls on the beta tool runner. One turn runs with `next_message`, and by the time it returns, `runner.params[:messages]` already holds that turn's assistant message and tool result. A new user request goes in through `feed_messages`, whose messages are passed as a splat rather than wrapped in an array. A higher token limit is set with `runner.params.update`. The remaining turns run under `run_until_finished`.

```ruby
runner = client.beta.messages.tool_runner(
  model: Anthropic::Model::CLAUDE_OPUS_5_6,
  max_tokens: 1024,
  max_iterations: 10,
  tools: [GetWeather.new],
  messages: [{role: "user", content: "What's the weather in Seattle?"}]
)

puts runner.next_message.content
runner.feed_messages({role: "user", content: "Now do Chicago."})
runner.params.update(max_tokens: 2048)
runner.run_until_finished
```